While prototyping a pull request reviewer, a developer starts from Anthropic's Python tutorial for async tools, the Claude Messages API feature for running slow tools in the background. Two runs go wrong in different ways.

The first run prints `Claude stopped early: max_tokens` in place of a test report. The tutorial's loop ends on any stop reason other than `tool_use` or `end_turn`:

```python
if response.stop_reason not in ("tool_use", "end_turn"):
    print(f"Claude stopped early: {response.stop_reason}")
    return
```

The request to `claude-opus-5-6` is set to `max_tokens=1024`. The remedy is to raise `max_tokens` in the loop's `client.messages.create` call and run the program again.

The second run exits with a 400 error. For that case, read the error's message and look it up in the "Async tool errors" reference on Claude Platform.